An agent fills in entry forms in a marathon organizer's desktop registration program. It often requests a click, some typing, and a key press in one turn. The developer wants each such group to close with a fresh look at the screen.

In the computer use toolset, `computer_toolset_20260801`, several `tool_use` blocks in one turn are called a batch action. A batch typically finishes with a `screenshot` call, but it can end without one. To ask for a screenshot at the end of every batch, put the request in the system prompt, for example:

```text
End each group of actions with a screenshot so you can verify the result before continuing.
```

The application has another option too: when a batch doesn't end with a screenshot, it can attach one as an extra `image` block on the batch's last result.